**Q: I noticed Sketch has a listing in the Claude marketplace. What does it actually let me do?**

The Sketch listing on the Claude marketplace, at claude.com/marketplace/plugins/sketch, connects Claude to Sketch's local MCP server, which is the component inside the Sketch Mac app that Claude connects to in order to work with your designs. The listing describes its purpose in one line: "Connect to Sketch's local MCP server to explore your designs, organize your documents, generate code, export assets, and more." In practice, that means four headline activities: looking through designs, putting documents in order, producing code and getting assets out of Sketch. The listing also says that you can explore, edit and export your designs with Claude, and it offers an "Add to Claude" button.